A freelance engineer is sketching, on a whiteboard, what happens after a customer clicks "Join" on a real estate agency's virtual tour page. She wants the order of operations right before writing code.

In the partner-built Zoom plugin from anthropics/knowledge-work-plugins, the REST API + Meeting SDK pattern (Pattern 3 of the guide "Retrieve Meeting Details and Subscribe to Events") describes a user-initiated runtime flow in three steps:

1. Call `GET /meetings/{meetingId}` to get the meeting number and password, and generate an SDK signature, which is a JWT.
2. Call `ZoomMtg.init()` and then `join()`, so the user joins the meeting in the browser.
3. Register `ZoomMtg.inMeetingServiceListener()` handlers for events such as `onUserJoin` and `onUserLeave`.

The handlers in step 3 receive events only for that specific meeting, so her tour page hears about its own call and no other.